Opening a session for an agent whose ID is already on hand is a job for application code, such as a PHP service calling `$client->beta->sessions->create`. Editing that agent's definition or adding an environment is a different job, recommended for the `ant` CLI and its `ant apply` command. Claude Managed Agents gives these two jobs names: running sessions is the data plane, while creating and updating agents and environments is the control plane.